**Limits on AI agents filing issues and pull requests for MCP**

An AI agent is not free to file issues or submit pull requests to the Model Context Protocol (MCP) project whenever it chooses. The project restricts when an agent may do either, and compliance is one of its ground rules. Those restrictions are written in a file on the `main` branch of the `modelcontextprotocol/modelcontextprotocol` GitHub repository, named `AGENTS.md`.